Samir's Windows bot posts reminders in a sales team's Zoom meetings, and he wants one word to stand out in bold or italics while the rest stays plain.

The Zoom plugin's Windows Meeting SDK chat example, in Anthropic's knowledge-work-plugins repository, styles text by character position. After `SetContent` and before `Build()`, it calls methods such as `SetBold(start, end)` and `SetItalic(start, end)` on the `IChatMsgInfoBuilder`. Its comments describe positions as 0-indexed, and the end argument is one past the last styled position: `SetBold(14, 18)` is given for positions 14-17, and `SetItalic(32, 38)` for positions 32-37. Positions need careful counting, since in the example's string "italic" starts at 32 but "BOLD" starts at 15, one later than the comment says.

```cpp
const wchar_t* content = L"Hello, this is BOLD and this is italic";
builder->SetContent(content);
builder->SetBold(14, 18);
builder->SetItalic(32, 38);
IChatMsgInfo* msgInfo = builder->Build();
```